**Realistic fixtures for unit-testing a computer use dispatcher**

*I want to test my handlers offline. What does a full call from the API contain?*

Under `computer_toolset_20260801`, each call is a `tool_use` block in Claude's response with an `id`, the member in `name`, `"toolset_name": "computer"`, and that member's parameters in `input`. This one presses Tab four times:

```json
{
  "type": "tool_use",
  "id": "toolu_01Sb4g7TkY9wLu3pX6zM8eQc",
  "name": "key",
  "toolset_name": "computer",
  "input": { "text": "Tab", "repeat": 4 }
}
```

For a second fixture, keep the structure, set `name` to `scroll`, and use this `input`, which means three wheel clicks downward at that point:

```json
{ "coordinate": [500, 400], "scroll_direction": "down", "scroll_amount": 3 }
```

Neither input has an `action` field, so dispatch on `toolset_name` and `name` together.